**Flashcards: Claude Platform user profiles**

These cards cover user profiles, the Claude API objects that let Anthropic separate the requests of each end customer (a person or company using Claude through your product) from the rest of your organization's traffic.

**Front:** What is the smallest body that `POST /v1/user_profiles` accepts?
**Back:** An empty JSON object, `{}`. Every field is optional, and the response is a user profile with its `uprof_` ID.

**Front:** Which type of profile results when the request has no `access_type`?
**Back:** An `application` user profile, the type for end customers who use your product.

**Front:** Who generates the `uprof_` ID, and what can be read from it?
**Back:** Anthropic assigns it. The ID is opaque and holds none of the details you provided.

**Front:** How often is a profile created, and how often is its ID sent?
**Back:** It is created once for each end customer. The ID is sent on every request made for that customer.

**Front:** What does Anthropic add to a profile?
**Back:** Program status or enforcement status. Everything else in it is what you sent about the customer.

**Front:** Does a profile store the customer's conversations with Claude?
**Back:** No. Conversation content is not part of a user profile.

**Front:** Do user profiles change what you pay?
**Back:** On their own they leave billing and pricing as they were. If you use Linked billing, the profile also identifies the customer to bill.

**Front:** What sets the number of profiles for a platform that offers end customers Enterprise Frontier Safeguards, or zero data retention on certain models?
**Back:** The classification of each offering, which that platform does first.